Ben volunteers as webmaster for a community theater and used AI to build its ticket page. He has heard he should confirm that everyone can use it, but he doesn't know what to test in the hour he has.

The Accessibility criterion in Claude Academy's lesson "Discernment for user experience" gives him three concrete checks. It asks whether an AI-built interface passes color contrast, screen reader and keyboard navigation checks. The lesson, Lesson 7 of the "AI Fluency for Builders" course, also warns that AI does not get accessibility right by default, so the audit is needed even when the page looks finished. Ben can run the three checks in turn and document what AI missed, as learners do in the course's clinic app exercise.